At the `low` level of the effort parameter, which trades intelligence for speed and cost, Claude Opus 4.8 has some risk of under-thinking on moderately complex tasks. When reasoning on complex problems looks shallow, the better fix is to raise effort to `high` or `xhigh`, not to prompt around it. If latency forces you to stay at `low`, add targeted guidance such as:

```text
This task involves multistep reasoning. Think carefully through the problem before responding.
```